One tool on Oksana's Model Context Protocol (MCP) server reads invoices and another deletes them, yet users approve both with a single all-or-nothing permission. When a call is refused, they get no hint about what to do next.

The MCP Authorization Interest Group discusses this under scope and permission granularity. The topic asks whether and how MCP servers should advertise fine-grained scopes, per tool or per resource, and how clients should request and present them. It also extends to granularity beyond scope strings: Rich Authorization Requests, structured denials, and remediation hints. These are subjects of discussion in the group, which gives feedback and does not itself accept changes to the protocol. Oksana can bring her invoice example to a thread in `#auth-ig` on the MCP Contributors Discord, covering both the coarse permission and the unhelpful refusal.